Two nearly identical record classes sit in the codebase of a language-learning app on the Claude API: one for "someone at Anthropic looked at a message" and one for "Anthropic kept a message longer". The maintainer suspects that one is redundant.

One class is enough. Access Transparency writes both records to the Compliance API Activity Feed, and a `cmek_preserve` preservation event has the same fields as an `anthropic_access` view event. Only the event type differs, so a single parser handles both and branches on `type`. This excerpt shows a preservation event:

```json
{
  "type": "cmek_preserve",
  "created_at": "2026-07-02T09:41:53.204118Z",
  "accessed_at": "2026-07-02T09:41:50.118764Z",
  "accessor_department": "Safeguards",
  "reason_code": "policy_violation_investigation"
}
```

The label for one field should change with the type. On an `anthropic_access` event, `accessed_at` is when the access occurred. On a `cmek_preserve` event, it records when the content was preserved.